Developers who store refresh tokens for Sign in with Claude, a beta service, shouldn't wait to be told that a user's link to their app is gone, because Anthropic sends the app no notification of it. The ending shows up when the app tries to refresh that user's tokens and the request fails. The link in question is called a sign-in connection, and the error the refresh returns is `invalid_grant`. An expired or replaced refresh token produces that code too, so the error alone doesn't confirm that the connection ended.